**Does fetching an External Storage bucket in the Claude Admin API probe it right then? I want to poll it every minute as a health check.**

Polling that often gains you little, because `GET /v1/organizations/external_storage/{external_storage_id}` doesn't test the bucket when you call it. External Storage is the Admin API's name for a customer-owned storage bucket, and the response reports a stored result from Anthropic's check, which runs once a day. Two fields matter:

- `status.healthy`: whether the bucket passed the latest check that reached a result.
- `status.last_checked_at`: when that check ran.

Read them together, since `true` describes the bucket as of that timestamp. The request needs the beta header `anthropic-beta: efs-2026-10-01` and an Admin API key or `org:admin` token.